# Policy draft: conditions for starting and continuing EFS service

This draft lists what a platform offering Enterprise Frontier Safeguards (EFS) confirms before and after it sends a customer's real traffic to Claude.

**1. Terms.** Where customers apply to Anthropic directly, the platform accepts the EFS terms during organization setup. Earlier acceptance of the zero data retention (ZDR) terms does not substitute for this.

**2. Offering type.** In the same direct-application case, a platform with a non-promptable offering determines which customers it can serve with EFS first, and sends links only afterward.

**3. Verification.** No real requests are sent for the platform's first EFS customer until the setup is verified. The method depends on the bucket:

| Situation | Method |
| --- | --- |
| The platform holds the bucket | Test requests with the customer's user profile ID, sent through the workspace with EFS on |
| Another workspace already sends data to the platform's bucket | "Check your setup" in the EFS setup guide |
| The customer holds their own bucket | The check for a linked workspace |

**4. Test content.** Test requests that carry a customer's user profile ID are attributed to that customer by Anthropic, so their content must be harmless.

**5. Continued use.** For a customer who applied to Anthropic, three features on the user profile govern ongoing service: `storage`, `cmek` and `human_review_exemption`. The platform keeps checking them after onboarding and uses EFS for that customer only while they remain `active`.

**6. Exit.** To end EFS for such a customer, the platform moves the customer's traffic.